The ICD-10 connector in Claude supports audits of procedure coding specificity organized by body system. An auditor might write: "Find all gastrointestinal resection procedures by body system. Are we coding to the appropriate specificity level?" Procedure codes come from the 2026 ICD-10-PCS (Procedure Coding System) set, which covers inpatient procedures with codes of exactly 7 alphanumeric characters. The connector's `get_by_body_system` tool retrieves these codes using the body system character, usually the second character of the code, where D stands for Gastrointestinal.